Searching for a per-model toggle has cost a developer at a translation agency most of an afternoon. The agency's pipeline uses one Claude model for draft translations and another for final polish, both from the same workspace, and the developer wants only the polishing step tied to agency-owned storage.

No such toggle exists. On Claude Platform, Enterprise Frontier Safeguards (EFS), the beta Zero Data Retention (ZDR) offering with customer-owned storage, applies to every request to every model in a workspace where it is enabled. One workspace can't use EFS for some models and not for others.

The way to split traffic is to use separate workspaces. The developer enables EFS on a workspace for the polishing step and leaves drafting in the other. Each request then chooses its workspace by API key or workspace ID.